**Was Delivery Hero planning to keep Herogen as a small side project, or put more people on it?**

It planned to grow it. According to the Claude customer story on Delivery Hero, Rodrigue Schäfer, the company's Vice President of Platform, was set to expand the team behind Herogen and to raise its year-end ambitions significantly. Herogen is Delivery Hero's autonomous software delivery agent: it picks up tasks assigned through Jira, writes the code, runs tests and submits pull requests. It began as a self-funded virtual team of one principal engineer and two staff engineers inside Schäfer's organization. The planned expansion followed a Q1 2026 in which Herogen finished at 18 times its original goal for merged pull requests.